After a regional reorganisation, an IT administrator must rebuild the sales team structure in Zoom: open new teams, close old ones, rename a few, shift some under different parents and reshuffle people. She wants one permission for the script.

The Zoom plugin for Claude (anthropics/knowledge-work-plugins) lists `iq_team:write:admin` among Zoom's classic OAuth scopes, which are named permissions tied to APIs. Its description is "team resource read&edit", and its Zoom IQ APIs are:

- Create Team, Delete Team, Update Team name, Move team to new parent
- Assign Team Members, Unassign Team Members
- Assign Team Managers, Unassign Team Managers
- Grant additional access to current team, Grant additional access to target teams
- Remove additional access from current team, Remove additional access from target teams

Every step of her plan maps to one of these. Listing APIs such as List Team Members appear under `iq_team:read:admin` instead.